The SDK fallback for Claude Managed Agents setup replaces `ant apply` (`ant` CLI 2.18.0 or later, the primary route) when the user declines `ant` or it cannot be installed. It is a one-time step, labeled as such, that makes two calls in order (arguments omitted here) and saves the resulting IDs:

```python
# ONE-TIME SETUP - run once, save the IDs
environments.create(...)
agents.create(...)
```

On Claude Platform on AWS, or on Claude Models on Google Cloud (Anthropic managed), these calls use that platform's own client.